**Is there any supported route to keeping recent turns verbatim after a summary without invalidating their thinking?**

Yes, the Claude API's `compact-2026-09-04` beta, which provides on-demand compaction. The background is preserved thinking: on models such as Claude Fable 5.2, Opus 5.5+ and Sonnet 5.5+, a `thinking` block must be replayed after the same system prompt, tools and messages that produced it, so only append-only changes keep it valid.

With the beta, two patterns become append-only for that check. One is yours, keep-tail compaction. The other is background compaction, where a second request writes the summary while the session continues and the summary is then swapped in. Without the beta, both are recurring breaks with no append-only client-side form, and simple synchronous compaction is the recommended alternative.